Catching up on what colleagues have said about a file often means searching email and chat. Four tools offer another route by handling a file's comment threads in a single place: `get_file_comments`, `reply_to_comment`, `resolve_comment` and `add_comment`. They are part of Rockhopper MCP, the Claude marketplace entry that lets someone read a thread, answer it and mark it resolved by way of an AI assistant.